The Messages API, prompt caching, thinking, citations and structured outputs are all supported for Claude on `bedrock-runtime`, the Amazon Bedrock endpoint behind the `InvokeModel` and `Converse` APIs. One of the five carries a limit. Prompt caching on this endpoint works with explicit cache breakpoints only, because automatic prompt caching through the top-level `cache_control` field is not supported.